A workflow, as Claude Managed Agents (beta) uses the word, is a program authored by the session's agent. It runs many agents in phases and combines what they produce. The server executes it in the background as one workflow run. Its agents come from one of two places: the workflow defines them, or it picks them from a list that you provide. You can follow the run phase by phase and read each of its threads.